Documentation for Anthropic's TypeScript SDK goes on the docs site, so `README.md` keeps a single documentation link and gains nothing more. In the code, doc comments belong on public API, and a behavior change means updating them together with any Markdown guide for the feature. Other comments are omitted by default, or held to one or two lines explaining a non-obvious reason. Restating code, telling its history, recording tracked work and noting another SDK's behavior are all ruled out by `CLAUDE.md` in the anthropic-sdk-typescript repository.